**Q: We run an orchestrator with parallel workers. Can I tell which thread spent what, and is there anything to stop fan-out from running up the bill?**

Both needs are covered in a Claude Managed Agents multiagent session (beta `managed-agents-2026-04-01`). For cost attribution, meter each thread through its typed per-thread cumulative usage, `usage.list_cost`. Because every worker instance runs in its own session thread, the per-thread figures let you attribute cost to individual workers. For the spending risk, use a session budget, which serves as the guardrail on fan-out, meaning the orchestrator's delegation of work to parallel workers. The Claude Cookbook orchestrator-pattern notebook, published July 2, 2026, covers the per-thread metering, the cost attribution and the session budget.